# Worked Example: Onboarding an Engineer With Anthropic's HR Plugin

A manager has an engineer named Priya Shah joining soon. An upcoming start date is one of the cases that the `onboarding` skill is meant for. The skill belongs to the `human-resources` plugin in Anthropic's anthropics/knowledge-work-plugins repository and generates an onboarding checklist and first-week plan. It also suits building the pre-start list of accounts, equipment and buddy, scheduling Day 1 and Week 1, and setting 30/60/90-day goals.

**Step 1: run the command.** The usage form is `/onboarding $ARGUMENTS`, and the argument hint reads `<new hire name and role>`. The manager therefore types:

```
/onboarding Priya Shah, Engineer
```

**Step 2: let the HR system fill in data.** Suppose the company's HRIS (human resources information system) is connected. In that case the skill instructs Claude to pull Priya's details and the team org chart, and to auto-populate the tools access list from her role.

**Step 3: review the Week 1 checklist.** The template for the first week is:

```markdown
### Week 1
- [ ] Complete required compliance training
- [ ] Read key documentation: [list for role]
- [ ] 1:1 with each team member
- [ ] Shadow key meetings
- [ ] First small task or project assigned
- [ ] End-of-week check-in with manager
```

The placeholder `[list for role]` marks where documentation for an engineer goes.

**Step 4: check the plan against the skill's tips.** One tip is to customize for the role, because onboarding an engineer differs from onboarding a designer. Another warns against overloading Day 1. Priya's first day should go to setup and relationships, and her deep work begins in Week 2.